**Reading a project document with or without its body**

Metadata about a project document, with the content body left out, is available from Anthropic's Compliance API at `GET /v1/compliance/apps/projects/documents/{document_id}/metadata` (Get project document metadata). For the content and detailed information, a caller omits the suffix and requests `GET /v1/compliance/apps/projects/documents/{document_id}` (Get project document content). Deleting the document for compliance purposes uses `DELETE /v1/compliance/apps/projects/documents/{document_id}`, the Delete project document endpoint.